**Q: I figure resending the message history after `pause_turn` restores everything, including the CSV that Claude's code execution tool created. True?**

The history alone doesn't keep files. `pause_turn` is the Claude Messages API stop reason for a server-tool loop that reached its iteration limit. If that response includes a `container`, the follow-up request has to carry its ID. Leave it out and the API starts a new container, losing the files from earlier in the turn. A Python example:

```python
messages.append({"role": "assistant", "content": response.content})
container_id = response.container.id if response.container else None
continuation = client.messages.create(
    model="claude-opus-5-6",
    max_tokens=4096,
    messages=messages,
    tools=[{"type": "code_execution_20250825", "name": "code_execution"}],
    container=container_id,
)
```

These steps are for requests without Resumable Messages (beta). With that feature enabled, continue the turn using its resumption token.